For months, the developer of a sports-recap app has throttled outgoing requests with one home-made counter covering all Fable models. That worked while the app called Claude Fable 5 and Claude Fable 5.1. The plan is to send match-day traffic to Claude Fable 5.2 through the same counter and the same ceiling.

The counter worked because Claude Fable 5.1 and Claude Fable 5 share one rate limit, the cap on how much an application can send. Claude Fable 5.2 isn't part of that shared limit; it has its own. The number stored in the counter describes the older pair and says nothing about the new model. Before moving production traffic from `claude-fable-5-1` to `claude-fable-5-2`, the developer should check the rate limit for Claude Fable 5.2 and track that model separately from the two older ones.